# How to open and read your organization's Config page in Claude for Government

These steps are for organization owners in Claude for Government, the people who decide how the product behaves for all members of their organization. The Config page in the admin portal holds the product settings that apply to everyone in the organization.

1. **Open the organization view.** The admin portal has a Config page at the tenant level too, so confirm that you are in the organization view before going further.
2. **Go to Settings > Config.** This path brings up the organization-level Config page.
3. **Keep the scope in mind as you work.** You are setting product behavior for everyone in your organization, not for your own account alone.
4. **Look at the labels on connectors and plugins.** Any connector or plugin that your tenant has added appears with the label **Inherited from your tenant**. The tenant is the level from which your organization inherits these items.
5. **Leave inherited items as they are on this page.** A connector or plugin labeled **Inherited from your tenant** cannot be changed from the organization-level Config page, even by an organization owner.

On a first visit, it helps to note which connectors and plugins carry the inherited label. That short inventory separates what the tenant supplied, which you can see on the page but not edit there, from what your organization has added itself.